**Q: A sandbox provider I like for my Claude Agent SDK deployment offers only throwaway disk. Does that rule it out? What about its networking features?**

Not necessarily. Check whether a provider offers durable volumes or only ephemeral disk, then compare that with your session pattern. The hybrid pattern, where containers spin down when idle and restore the session when the user returns, needs durable storage somewhere. That storage can sit in the sandbox or alongside it, so with an ephemeral-disk provider you have to supply it alongside.

On networking, regulated environments should check for three capabilities: custom egress rules, outbound proxies, and private VPC peering.